A data engineer loading activity history into a warehouse sees his job crash on some records about scan project membership, because a value he assumed was always present is missing. The records are `claude_code_security_scan_project_member_updated` activities from the Compliance API endpoint `GET /v1/compliance/activities`, which log access changes on Claude Code Security scan projects. The missing value is `access_via`, the field describing how the actor was authorized to make the change. It is optional, may be null, and has two expected gaps. It is absent when no project relationship was involved, as with an automated change. Events recorded before the field was introduced also omit it. His schema should allow an empty `access_via`, and his reports should not assume that an empty value means automation, since older events look the same.